**Q: I'm new to claude-for-manufacturing. If a diagnosis comes in while the machine is still broken, my understanding is that the daily report puts it at the top of exceptions and doesn't treat the suspected cause as settled. Have I got that right?**

Yes. The worked example in the plugin's downtime record contract covers this case: a stoppage with `ended_at` null and `diagnosis_state` set to `advisory`. The `daily-production-report` skill must do four things with it. It appends the record as a `downtime_events` row. It leads the exceptions section with it, because the machine is still down. It prices the stoppage as "unpriced so far" rather than zero minutes. Finally, it gives the leading cause with its confidence (`medium` in the sample) and its `advisory` state stated, not as the established reason for the stoppage.